The IT technician at a design agency is preparing Windows laptops for new hires who will use Claude Code. His checklist begins with installing Git for Windows, and he wonders whether Claude Code still needs that step.

As of Claude Code 2.1.120 (April 28, 2026), Git for Windows, which supplies Git Bash, was no longer required on Windows. When it was absent, Claude Code used PowerShell as its shell tool, the tool through which Claude runs commands. An earlier release, 2.1.119 (April 23, 2026), allowed PowerShell tool commands to be auto-approved in permission mode, matching how Bash behaved.

The technician can leave Git Bash off the list of Claude Code prerequisites, provided that `claude --version` on each laptop reports 2.1.120 or later.